An online chess coach chats with students through Claude Opus 5. Its developer wants replies with no reasoning step, starting each session at a modest effort level and jumping to a level above `high` when a student pastes in a tricky endgame.

That plan hits two limits of turning off thinking on the Messages API. Several models switch thinking off only at `high` effort or lower, and on those models effort can't change partway through a conversation. Claude Opus 5 and Claude Haiku 5.5 take `thinking.type` `disabled` under that ceiling, and Claude Sonnet 5.5 takes `between_tools` under the same one.

To run the coach with thinking off on Claude Opus 5, choose one effort level, `high` or below, when the session starts and keep it throughout. Effort still shapes the text and tool calls.